A site leader needs one overall equipment score for a weekly call, but the plant's data supports only two of its three ingredients. She asks whether the gap can be treated as neutral. The Claude for Manufacturing daily-production-report skill says no, and calls this the rule that matters most: never substitute 1.0 for a missing component of OEE, which is availability × performance × quality. Claude is told to report the components it has and say the composite is unavailable. The rule applies the plugin's shared `absent-is-not-zero.md` guidance to the most-watched number in the plant, where the mistake fails in the flattering direction. The skill sums it up as "Absent is not zero, and absent is also not one hundred percent."